**Design Note: A Team of Agents on Claude Platform**

**Goal.** We want several agents to cooperate on a research task, each handling part of the material.

**Surface.** The system is agentic, so we begin from Claude Platform's default for agents, which is Claude Managed Agents. We see no reason so far to depart from that default. Managed Agents is in beta, and we accept that status for this project.

**Precondition.** Managed Agents is not necessarily available on every platform through which developers use Claude. Before implementation starts, someone on the team must verify that our platform offers it. If it does not, the surface decision has to be reopened.

**Coordination.** We plan to use dynamic workflows, the Managed Agents feature in which many agents move through a job's pieces phase by phase. It is meant for teams of agents and for work that fans out. Our task is both: the material splits into parts, and a group of agents covers them.

**Spending control.** Token use comes from every agent that takes part in a dynamic workflows run, so the session must carry a budget. Whoever sets it should remember the unit: the amount of a Managed Agents budget is given in cents, which makes "500" equal to $5.

**Open items.**

1. Confirm Managed Agents availability on our platform.
2. Agree on the session budget and record it in cents.
3. List the pieces of the research task that the agents will work through.